Kenji manages infrastructure for a research lab whose Claude access runs through a Google Cloud project. He needs to remove a key configuration that is no longer used, and he wants to authenticate with the gcloud credentials already set up on his laptop.

On Google Cloud (Anthropic managed), the beta Delete External Key endpoint takes a gcloud application-default access token as the bearer token:

```bash
curl https://claude.googleapis.com/v1/projects/$ANTHROPIC_GOOGLE_CLOUD_PROJECT/locations/global/claudeOrganization/invoke/v1/organizations/external_keys/$EXTERNAL_KEY_ID \
    -X DELETE \
    -H 'anthropic-version: 2026-10-21' \
    -H "Authorization: Bearer $(gcloud auth application-default print-access-token)"
```

The host is `claude.googleapis.com`. The path names his project through `ANTHROPIC_GOOGLE_CLOUD_PROJECT`, uses the `global` location, and passes through `claudeOrganization/invoke` before the usual `/v1/organizations/external_keys/` path and the config's ID. The shell fills in the token by running `gcloud auth application-default print-access-token`. Kenji's request deletes the external key config, and it is rejected if any workspace still references that config.